Some questions are larger than a single daily exchange with AI, such as when AI should be used and how. Two competencies guide those bigger decisions: choosing what goes to AI and what you keep (Delegation), and taking complete ownership of the result whatever part AI played (Diligence). The 4D Framework for AI Fluency, as taught in Claude Academy's AI Fluency for Builders course, groups these two as the outer loop.